**My manager wants to know what testing our Claude API cost ideas will itself cost. How do I estimate that?**

For a minimal eval, use inputs × configs × baseline cost per task. As an illustration, 25 inputs across 4 configurations at a $0.02 baseline comes to $2. An effort sweep means several configurations at several trials each, so count every run you plan. If a model grades the outputs, that judge is extra API spend. Present the total expected runs and cost, and get them approved once as a budget instead of run by run. Treat a shadow-run on live traffic separately: it roughly doubles production spend for as long as it lasts and needs its own approval.